Oluwaseun edits grant proposals in Word with tracked revisions on. After asking Claude to turn a paragraph into numbered steps, she wonders what Claude for M365 tells Anthropic about the file she has open.

The add-in's diagnostic metrics describe the file's state. They say whether the open file is the sample file that opens when the add-in is installed, and whether it is read-only. In Word, they also give the file's Track Changes setting and the kind of list edit Claude attempted: a new bulleted list, a new numbered list, or an item added to a list.

For her proposal, the metrics show that it is not the sample file, whether it is read-only, the Track Changes setting, and that Claude attempted a new numbered list. Before sending metrics, the add-in removes a list of fields that includes file names and connector names.